An ID token from Sign in with Claude (beta) can still be valid after the user's link to the app is gone, since it lasts until its expiry 10 minutes after being issued. An access token may also work briefly, stopping within a few minutes, while a refresh token fails immediately. This is the pattern that follows an unlink of the sign-in connection, no matter who performed it.